Environment workers for Claude Managed Agents (beta) act on the permission outcome of each custom tool call, in the same way that the SDK tool runners do. That outcome is the call's `evaluated_permission`, which is `allow`, `ask` or `deny`. The behavior holds in Python SDK 2.16.0, TypeScript SDK 1.16.0, Go SDK 2.17.0 and later. For any call evaluated as `ask`, the application remains the one that sends the confirmation.